To turn HTML, CSS and JavaScript into a Classic Unbounce landing page through Unbounce MCP, the relevant tools are `create_page_from_html`, `create_variant_from_html` and `update_variant_from_html`. Best practices for this kind of authoring are bundled with the Unbounce Landing Page Builder plugin, available in the Claude marketplace, and the skill that holds them is called `mcp-page-authoring`.